A solar installer's quoting tool takes a nested `Roof` model. Pydantic, the Python library generating the schema for the company's MCP (Model Context Protocol) server, moves that model into `$defs` and points to it:

```json
{
  "type": "object",
  "properties": { "roof": { "$ref": "#/$defs/Roof" } },
  "$defs": {
    "Roof": { "type": "object", "properties": { "pitch": { "type": "string" } } }
  }
}
```

This form can't be declared as a custom tool on a Claude Managed Agents (beta) agent, because `input_schema` rejects reference keywords such as `$ref` anywhere in the schema. The rule applies when a self-hosted sandbox worker wraps the server, since the MCP `inputSchema` maps directly onto the custom tool's schema.

Before declaring the tool, inline the schema: replace each reference with the definition it points to.

```json
{
  "type": "object",
  "properties": {
    "roof": { "type": "object", "properties": { "pitch": { "type": "string" } } }
  }
}
```

Other generators that factor schemas into `$defs` need the same treatment.